**The `period` parameter when approving a spend limit increase request**

`period` is an optional body parameter of the Claude API's Approve Spend Limit Increase Request endpoint, `POST /v1/organizations/spend_limit_increase_requests/{spend_limit_increase_request_id}/approve`. A spend limit's period is the length of the window over which the limit resets. The parameter accepts `"daily"`, `"weekly"` or `"monthly"`, and it may also be null. Its default is the period on which the member was blocked.

```json
{
  "amount": "50000",
  "period": "weekly"
}
```